Agent Battle, the Claude Managed Agents Minecraft workshop demo in anthropics/cwc-workshops, never asks participants to create tunnels. Each participant's bot dials out, opening a WebSocket connection to the event server's `/relay/ws` endpoint. The agent running in the cloud then reaches that bot at `/p/<key>/mcp`, a per-participant MCP path on the same server. Because the connection starts from the bot's side, the event server is the only component that needs a public URL.